**Where are the upgrade notes for going from Claude Mythos 5.1 to 5.2? I can't find a guide with "Mythos" in its name.**

Look inside the Claude Fable 5.2 migration guide. Anthropic placed the material on migrating from Claude Mythos 5.1 to Claude Mythos 5.2 there, and it describes what changes when you move between the two versions.

The direction of the move follows from where each model stands. Claude Mythos 5.2 is the current Mythos model, and Claude Mythos 5.1 (model ID `claude-mythos-5-1`) is the earlier release, dated September 1, 2026. Claude Mythos 5.1 still has the status "Active (verification required)", which means that only organizations verified through Anthropic's verification programs can use it.